**Claude Code and Slack: the launch**

Claude Code and Slack is an integration that Anthropic introduced on December 8, 2025. It gave users the ability to delegate tasks to Claude Code directly from Slack. At launch the feature was in beta as a research preview. Anthropic described its purpose as making it easy to move context from Slack conversations into coding sessions.